# Troubleshooting: a tool span is missing from a Managed Agents trace

**Symptom:** A Claude Managed Agents session used or requested a tool, but the OpenTelemetry spans from the Claude API (`service.name` of `claude-platform`) show no matching tool span. Check these causes in turn.

**The tool ran in a self-hosted sandbox.** Agent toolset tools normally run on the API and get an `anthropic.tool_use <tool>` span from it. In a self-hosted sandbox the environment worker runs them, so the span comes from the worker in the Anthropic SDK. Look among the SDK's spans.

**The tool is one that your application runs.** The API emits nothing when the model asks for such a tool, for example a custom tool. An `anthropic.custom_tool_use <tool>` span comes only from the SDK, when a tool runner runs the tool.

**The agent used a multiagent tool or the advisor tool.** Neither gets a tool span from the API on Managed Agents.

**The use was denied.** No tool span appears when the server denies the use under the `auto` permission policy, or when the application denies it in a `user.tool_confirmation` event.

**The MCP connection failed.** MCP tools get an `anthropic.mcp_tool_use <tool>` span. If the connection to the MCP server fails on Managed Agents, the span name omits the tool name, so a search for the full name misses it. Search by the prefix.

**You expected a span for the agent's script.** With async tools, the agent writes a script to call its tools, and that script has no span. The tool spans sit under the `anthropic.session.turn` span for the turn in which each tool runs.